**Error codes added to the Anthropic PHP SDK in versions 1.21.0 to 1.24.0**

- `mcp_server_name_invalid` was added in version 1.21.0 (2026-12-14).
- `organization_mcp_servers_disabled`, `organization_media_urls_disabled` and `schema_compilation_rate_limit_exceeded` were added in version 1.23.0 (2026-12-18).
- `cmek_not_approved` was added to message creation in version 1.24.0 (2026-12-21).

Each of these is an API error code, and PHP error handling that matches on one of them can use the version listed as the point where the SDK added it.